**True or false: six claims about end customers applying for ZDR**

Each claim concerns Claude Platform vendors whose customers ("end customers") apply to Anthropic for zero data retention (ZDR) on Covered Models.

1. *"Any established, publicly verifiable company qualifies."* False. Verification from public records is one of three conditions. The company also needs a direct agreement with the vendor and must use the vendor's product for its own internal business use. Vendors send enrollment links only to customers who need ZDR and are likely to qualify.

2. *"A company buying API access from the vendor can apply like anyone else."* False. That relationship corresponds to a `passthrough` user profile, which can't get ZDR through this path.

3. *"The vendor needs a Legacy ZDR arrangement first."* True. The organization that serves end customers must have one, and the account team is the contact if it doesn't. The vendor also needs an admin who can accept the terms in the Verification Portal.

4. *"An organization with HIPAA readiness can issue the enrollment links."* False. The organization that creates user profiles and links has to be without HIPAA readiness, on the Claude API, and set to **Customer use** in the portal. It is usually the one serving end customers.

5. *"Vendors that check and mark eligibility themselves use this path too."* False. They follow a different route. Vendors on a cloud platform, and those whose end users can't direct or prompt the model, consult separate guidance before proceeding.

6. *"A customer wanting Enterprise Frontier Safeguards as well still gets ZDR this way."* True. The Safeguards onboarding is handled through its own process.